**claude-code-playground code of conduct: any FAQ? Other languages?**

Both exist, and both are on the Contributor Covenant website. The `CODE_OF_CONDUCT.md` file in Anthropic's GitHub repository anthropics/claude-code-playground is adapted from version 2.1 of the Contributor Covenant, and it sends readers to two pages there. For answers to common questions about the code of conduct, it points to the FAQ at https://www.contributor-covenant.org/faq. For translations, it points to https://www.contributor-covenant.org/translations. Reporting an incident is handled separately: the document says abusive, harassing or otherwise unacceptable behavior may be reported to the maintainers listed in the repository's `CODEOWNERS` file, or to GitHub using its content reporting tools.